**Reading `thinking_mismatch_allowed` in a response**

`thinking_mismatch_allowed` marks a single thinking block that failed the prefix check and still reached Claude. The check fails when `system`, `tools`, or an earlier message differs from what the block recorded. These entries appear in the Claude API's `input_transformations` array, one per block, when the request sends the beta header `thinking-binding-controls-2026-08-01` with `prefix_mismatch_behavior` unset and gets no error, as can happen on Claude Fable 5.1.

```json
{
  "type": "thinking_mismatch_allowed",
  "path": "messages.1.content.0",
  "reason": "prefix_binding_mismatch"
}
```